# Lab exercise: wire a pytest suite for `anthropic` Python SDK 1.x

In this exercise you prepare a test suite that fakes Claude API traffic after an upgrade to 1.x of the `anthropic` Python SDK, which uses `httpx2` (a fork of `httpx`) for HTTP.

**Part 1: classify each fake.** A transport-level fake is built directly into the client, as in `httpx2.Client(transport=httpx2.MockTransport(handler))`, where the handler takes an `httpx2.Request` and returns an `httpx2.Response`. Changing the import to `httpx2` is all it requires. A patching tool such as `respx`, `pytest-httpx` or `vcrpy` modifies `httpx` itself, so it silently misses the SDK's requests until `httpx2.alias_httpx()` has run early. That call makes `import httpx` and `import httpcore` resolve to `httpx2` and `httpcore2`.

**Part 2: write the plugin.** If any patching tool turned up, add this module:

```python
# tests/_alias_httpx.py
import httpx2

httpx2.alias_httpx()
```

**Part 3: load it early.**

```toml
# pyproject.toml
[tool.pytest.ini_options]
addopts = "-p tests._alias_httpx"
pythonpath = ["."]
```

Loading it as a plugin puts the alias ahead of `respx`, `pytest-httpx` and the test modules. When the project already sets `addopts`, merge `-p tests._alias_httpx` into that value and keep the existing options. Projects configured through `pytest.ini`, `setup.cfg` or `tox.ini` use the equivalent settings there.

**Part 4: look beyond the tests.** The plugin is the placement for pytest. For tracing or APM instrumentation in the running application, the same call belongs at the top of the entry point. Replacing the instrumentation with a `*-httpx2` package is not the fix, and such a name must be confirmed as a real, populated release before anyone depends on it.